No Hosted on Azure option exists for eleven Claude models on Microsoft Foundry, which are offered hosted on Anthropic alone. Four are Opus models: 5.6 (`claude-opus-5-6`), 4.7 (`claude-opus-4-7`), 4.6 (`claude-opus-4-6`) and the deprecated 4.5 (`claude-opus-4-5`). One is Claude Sonnet 4.6 (`claude-sonnet-4-6`). Three are Claude Fable 5.2, 5.1 and 5 (`claude-fable-5-2`, `claude-fable-5-1`, `claude-fable-5`). The last three, all limited availability, are Claude Mythos 5.2, 5.1 and 5 (`claude-mythos-5-2`, `claude-mythos-5-1`, `claude-mythos-5`). Invited Foundry customers can also use a research preview named Claude Mythos Preview.